Six hundred session IDs are waiting in the backlog of a mapping startup's transcript collector when every fetch starts returning a 404 with `Local sessions are not available.` The developer's instinct is to flush the backlog and rebuild it from the list call, but the list call returns the same error.

Local sessions are the ones that run on users' machines. Claude's Compliance API sends this message from every local session call, the list included, while those endpoints are unavailable to the parent organization. It has nothing to do with the session ID in the request, and it can be temporary.

The collector should keep its queued IDs. In Python, the check goes ahead of the usual 404 cleanup:

```python
if body["error"]["message"] == "Local sessions are not available.":
    keep_in_queue = True
```

Message text might be reworded over time.